A coordinator agent may need a wide team for direct delegation and a narrower one for workflow runs, which process work with many pieces. An engineering lead, for instance, spawns a reviewer, a test writer or itself as subagents, while its workflow runs use only the reviewer. Claude Managed Agents (beta) supports this because the `subagents` and `workflows` blocks of a `multiagent_20261001` config each carry a separate `predefined_agents` list. These two Python entries sit inside the `multiagent` dictionary, using IDs of agents created beforehand:

```python
"subagents": {"type": "enabled", "predefined_agents": [reviewer.id, test_writer.id, {"type": "self"}],
              "inline_agents": {"type": "disabled"}},
"workflows": {"type": "enabled", "predefined_agents": [reviewer.id],
              "inline_agents": {"type": "disabled"}}
```